**Q: Our `mcp_tool` hook stopped firing in Claude Desktop SSH sessions. It calls one of our `managedMcpServers` servers on the user's computer. How do I get it back?**

For third-party deployments, Claude Desktop v6.6395.0 (2026-11-17) changed SSH sessions to skip an `mcp_tool` hook that calls a `managedMcpServers` server on the person's computer. When the hook is skipped, the action gets only the usual permission check.

To keep the hook running, set the tool's exact name to `allow` in that server's `toolPolicy`. Weigh the side effect first: once the tool is set to `allow`, Cowork and Chat stop asking for that tool.